**Q: I've heard that Anthropic's internal threat detection work can affect which products the company releases. Is that actually true?**

Yes, according to Anthropic's article "How Anthropic's cybersecurity team built a threat detection platform with Claude Code." It says the company's Responsible Scaling Policy ties product releases directly to security commitments. As a result, the Detection Platform Engineering team, whose technical lead is Jackie Bow, helps determine what Anthropic can safely ship. That team handles defensive cybersecurity: it monitors systems for suspicious activity, triages security alerts and investigates anomalies before they become incidents. Anthropic describes this work as foundational for a company that is building increasingly capable AI models.